During an online chess club meeting, the organizer ended the session, and members were left wondering whether their internet had failed. Amara, the volunteer who maintains the club's web app, wants each kind of interruption to produce a suitable response.

The Zoom plugin for Claude has a Zoom Video SDK for Web example for the `connection-change` event, which reports connection state. On 'Reconnecting' the example calls `showReconnectingUI()`. On 'Fail' it logs an error with `console.error('Connection failed', reason)`. On 'Closed' it passes the reason to `handleDisconnect(reason)`:

```javascript
function handleDisconnect(reason) {
  // Reasons: 'ended by host', 'kicked by host', 'session ended', etc.
  cleanup();
  showDisconnectMessage(reason);
}
```

That function runs cleanup and then shows a disconnect message with the reason. The reasons include 'ended by host', 'kicked by host' and 'session ended', so Amara's members can see that the organizer closed the room.